**Do I need my own retry logic for batches during a KMS outage?**

I run overnight jobs through the Message Batches API in a Claude Platform workspace that uses our own encryption key. If our key service is unreachable midway, must I resubmit?

**Answer:** The Message Batches API handles those retries for you. When the key management service holding your customer-managed key (CMEK) can't be reached, it retries affected requests until either your key is available again or the batch expires. Restore access to the service before the batch expires, because retrying stops there. The Messages API behaves differently: failing requests return a 503 error with the code `cmek_key_unreachable`, and you retry them yourself. Customer-managed keys, which you hold in your own key management service, come through Enterprise Frontier Safeguards (beta) or Enterprise Data Controls.